**Valid key, but the transparency log endpoints return `Not found`. Is my auth broken?**

*Other Compliance API calls go through fine with the same key, so I'm puzzled.*

Your authentication may be fine. Across the Compliance API, a 404 `not_found_error` whose message is only `Not found` normally points to a request without an accepted credential or to a path that doesn't exist. The transparency log endpoints add another possibility: with a valid key, that same bare response can mean there is no log this particular key is able to read.

Since the body looks the same in each case, don't treat it as proof of a bad key. Once the key and path check out, consider that no readable log exists for the key.